`anyOf` is the keyword that replaces `nullable` in schemas sent to Claude Opus 5.6 for structured outputs or strict tool use. It lists two options, the original schema and `{"type": "null"}`. For a string field, that looks like this:

```json
{"anyOf": [{"type": "string"}, {"type": "null"}]}
```

The replacement belongs to a wider cleanup. Most keywords that aren't part of JSON Schema return a 400 error on Claude Opus 5.6, so they have to be removed.